Before a hobby baker connects Claude to the recipes he stores in Notes on his Mac, he wants to know exactly which operations it would have. The Read and Write Apple Notes extension, listed in the Claude marketplace, answers this by naming its tools, the individual operations it gives Claude. There are four:

```
list_notes
get_note_content
add_note
update_note_content
```

These line up with the four abilities in the extension's description: listing, reading, creating and updating notes in the macOS Notes app. `list_notes` corresponds to listing, `get_note_content` to reading, `add_note` to creating and `update_note_content` to updating. If the baker wants to change an existing sourdough recipe, `update_note_content` is the matching tool, while a recipe he has never written down matches `add_note`.